Finding prospects, researching accounts, adding verified business-to-business (B2B) data to buyer records and acting on intent signals can all be done from within a Claude conversation, according to one partner listing in the Claude marketplace. That listing belongs to ZoomInfo, which says its connector carries its verified B2B company and professional intelligence "into every conversation."